**Q: I fixed a bug in one hand-written code path in anthropic-sdk-rust. Can similar code elsewhere wait for a follow-up PR?**

No. The repository's CLAUDE.md contributor guide notes that much of the hand-written logic exists more than once, for example once for each way to send the same request, and a fix to one copy goes to the others in the same PR. It adds that sharing the logic through an internal helper beats keeping copies in step.

Two other library design rules are worth checking while you are there. Something presented as immutable can't be changed by the caller, so don't hand out a reference that lets them change it. A helper (hand-written public code built on the generated client) that makes requests hangs off the resource it belongs to.